A message's `content` is more flexible on the way into the Claude Messages API than on the way out. In a request, either of these forms is valid:

```json
{"role": "assistant", "content": "Hello!"}
```

```json
{"role": "assistant", "content": [{"type": "text", "text": "Hello!"}]}
```

The first is a plain string, and the second is an array of blocks. A response uses the array form, for example `[{"type": "text", "text": "Hello!"}]`.